`directory_connector_id` is the path parameter of List Connector Request Requesters (`GET /v1/organizations/connector_requests/{directory_connector_id}/requesters`) in the Claude API. It is a string holding the ID of the connector's listing in the connector directory, prefixed `mcpd_`. The same value appears as `directory_connector.id` on Connector Requests and on Connector Request Blocks. The endpoint is part of the Connectors API, a beta for Claude Enterprise organizations only, and organizations with HIPAA readiness enabled cannot use it.